A product manager named Farid is building an assistant with the Claude Agent SDK to draft competitor briefs. He pictures one worker gathering material and another critiquing the draft, and he can't say in advance which leads deserve more digging, since that depends on what turns up.

Subagents fit this case. They are the right choice when a task needs a few specialized workers, such as a researcher and a reviewer, and the lead agent should adapt the plan as results come in. A single agent suits a task that fits in one context window and needs no independent verification. A dynamic workflow, the Claude Code feature in which a JavaScript script coordinates agents, puts the plan in code and enforces it there. Farid wants the lead agent to change course along the way, which points to subagents.